Anthropic's logging recommendation for Claude Platform on AWS is to record your activity on at least a 30-day rolling basis. The purpose is to understand usage patterns and investigate issues. AWS CloudTrail, which can capture requests going through the AWS gateway, is configured within your own AWS account. Enabling logging gives neither AWS nor Anthropic access to your content beyond what is necessary for billing and service operation.